**Subfolder `.claude/skills` folders and the sandbox**

The `.claude/skills` folder inside a subfolder was handled differently in Code sessions after Claude Desktop v4.23118.1 (2026-11-09). When Claude Code's sandbox was on, skills kept in such a folder no longer loaded during a session. The way to use those skills was to start the session in the subfolder that holds them.